`otlp_resource_attributes` can hold a different value for each Claude for M365 user when it comes from a bootstrap endpoint or an ID token claim. With `entra_sso=1` set, each bootstrap request from the add-in includes the user's Microsoft Entra token, which lets your endpoint answer with a value specific to that user or team. If the deployment uses your organization's own Entra app registration, an ID token claim can carry the per-user value too. The key labels OpenTelemetry data sent to your collector and is ignored under Claude account sign-in.